**What "headroom" means for an eval**

*People keep saying our Claude app's eval "has no headroom." I'm new. What do they mean, and does it matter if my prompt ideas are strong?*

Headroom is the eval's ceiling minus your baseline score. As an illustration, a ceiling of 100 and a baseline of 97 leave 3 points. Compare that with the noise floor, which is the half-width of the paired-difference confidence interval on the target metric at your current cases and reps. If the noise floor were 5 points in that example, even a perfect result would sit inside the noise. Whenever the noise floor exceeds the headroom, a hill-climbing loop cannot show a real in-scope win, however strong the changes are. More reps, more cases or a finer-grained metric should come first.